The changes limit of the Claude Tag API covers every `POST` and every `DELETE` request that an organization sends. Its budget permits a burst of 60 requests, followed by a steady refill of 1 per second. Going over it produces `429 Too Many Requests`. The budget is counted per organization, and `GET` requests don't draw on it. The Claude Tag API, which manages Claude Tag in Slack, is a beta for Claude Enterprise organizations only.